A quality manager wants inspection results matched against production output. She has not noticed that the inspection system stopped saving new files weeks ago, so its dates barely touch the period that the production file covers.

Step 2 of the data-consolidate skill in Anthropic's Claude for Manufacturing plugin, the Freshness check, exists for this. Claude records each source's last refresh timestamp and the window of dates that it covers, and puts both in front of her before any joining and before any figure.

Where the windows do not overlap meaningfully, Claude refuses to join the sources and says so plainly. Joining them would produce a dataset full of manufactured mismatches. The governing rule is in `shared/absent-is-not-zero.md`, and the skill describes a stale export as "the normal failure here, not the exotic one."